**Nobody is going to reread our AI policy every time they have a doubt. Can Claude answer policy questions for staff?**

It can. If your nonprofit is verified, the Claude for Nonprofits plugin is installed by default, and it includes an AI use policy lookup skill. A staff member asks Claude "can I use Claude for this?" and the answer comes from your organization's own rules. The plugin has two prerequisites: Skills and Cowork must both be turned on for your organization. Cowork is the mode where you hand Claude a whole task and it works through it across your files and connected tools. Save the signed policy somewhere staff can already reach so the skill can be pointed at it.